Priya runs the books for a small design studio, and she spends much of her week asking questions of her accounting data in one window and writing up answers in another. She wants to know whether Claude can reach that data directly, so she can handle accounting and reporting work in one chat.

Anthropic's Claude marketplace has a listing that fits her question: Entendre, found at claude.com/marketplace/plugins/entendre. Its tagline reads "Manage accounting and reporting with agents." According to the listing, Entendre connects Claude to Entendre's Unified API, and that connection lets a user work across their accounting data from a single conversation. To set it up, Priya would open the listing page and use its "Add to Claude" link, which opens in a new tab.